Every morning Yusuf, an analyst at a trade association, copies articles out of his browser and pastes them into a Python script that asks Claude for a structured summary. He would like to hand the script a link instead.

The article summarization example in the April 2024 Claude Cookbook recipe on JSON extraction with tool use does this with two Python libraries. `requests` downloads the page, and BeautifulSoup parses the HTML so that the paragraph text can be collected:

```python
import requests
from bs4 import BeautifulSoup

url = "https://www.anthropic.com/news/third-party-testing"
response = requests.get(url, timeout=30)
soup = BeautifulSoup(response.text, "html.parser")
article = " ".join([p.text for p in soup.find_all("p")])
```

The last line takes the text of every `<p>` element and joins the pieces with spaces. The recipe then places `article` in the prompt for `claude-haiku-5-5`. Yusuf swaps in his own `url`.